Continuing after `pause_turn` spreads a single Claude turn over several Messages API responses. This stop reason is returned when the server-side loop that runs server tools reaches its iteration limit, and the application resends the paused content to carry on. A function that returns just the last response therefore returns only the final part of the turn. The paused responses have to be kept too if the application will display the whole turn or continue the conversation.